Staying inside a conversation with Claude while handling material that already lives in a Whimsical workspace is one purpose named in a Claude marketplace listing. From the conversation, a user can run a search of the workspace, read the boards and docs stored there, change them, and answer comments. The plugin that provides this is Whimsical.